**Token and introspection caches in an MCP server**

A token cache or introspection-result cache in a Model Context Protocol (MCP) server holds access tokens, or the authorization server's answers about them from token introspection (RFC 7662). Such a cache comes with two rules. The tokens it stores should be encrypted, and every entry should be deleted no later than the time its token expires.